Placing a credential's secret in some other header does not preserve the authorization value that Claude put on its own request. A match with any `bearer`, `basic`, `gcp_service_account_key` or `oauth2_jwt_bearer` credential in a Claude Tag Bundle triggers the removal. This applies to credentials of the types handled by the Claude Tag API (beta, Claude Enterprise organizations only). The header that Claude Tag takes off Claude's request is `Authorization`.